**The `write` tool config in `anthropic_beta_agent`**

`tools.agent_toolset_20260401.configs.write` holds the settings for the `write` tool in the `anthropic_beta_agent` resource of the Anthropic Terraform provider. It takes two attributes, and both are optional. The Boolean `enabled` says whether the tool is enabled and available to Claude, and it overrides the `default_config` setting of the toolset. The nested `permission_policy` controls whether calls to the tool are auto-approved or require confirmation.

```terraform
write = {
  enabled           = true
  permission_policy = { always_ask = {} }
}
```